A business school student writing about build-versus-buy decisions wants a company's own explanation of why it handed part of an AI feature to an outside provider.

Box offers one in Anthropic's Box case study. When Box added document creation to the Box Agent, its AI agent, it used Anthropic's Skills API and did not build the generation in-house. Darryl Sladden, Staff Product Manager for AI at Box, explained the reasoning: "Box's strength is in how enterprise content is managed, governed, and put to work." He continued: "The intelligence to make a good slide is a different problem, and it's one Anthropic has already solved." In practice, the agent searches Box for relevant source files and assembles context, and Anthropic's pre-built skills for PowerPoint, Excel, Word and PDF supply the expertise for producing the files.